**Q: In the single-agent-loop-kit support-desk app, the backend already blocks ineligible returns and hides addresses, so the prompt rules are just a backup, right?**

A: No, the plan from the 2026-10-09 audit found the opposite, and it lists both rules as hard limits that belong in a tool. `returns.md:15` says "NEVER create a return unless check_return_eligibility returned eligible: true", but `create_return` does not enforce it, so the prompt is the only guard. The rule "never reveal a full address" appears in `account.md:4` and `router.md:20`. Both `get_account` and `update_shipping_address` return the full address, so that rule holds only as long as those two prompts hold it.